ZDR, short for zero data retention, is unavailable for skills in Claude Managed Agents (beta), with a single exception: self-hosted Managed Agents under Legacy ZDR. Skills are file-based resources that give an agent domain expertise, and the sessions in which agents use them are stateful resources. A session's transcript persists until you delete it.